**Bootstrap handler works, CORS is set on it, yet skills never load in the Claude for Office add-in. Does the storage bucket need CORS too?**

Yes, it does. CORS, the response header check that lets a browser read from another origin, is needed on every URL your handler returns and not only on the handler. It is easy to ship a working handler that returns presigned skill URLs from a bucket with no CORS config, and the result is skills that never load.

The add-in is a browser, so it fetches `bootstrap_url`, each `mcp_servers[].url` and each `skills[].url` from inside the Office taskpane. Each response needs this header, or the browser blocks it even when the server returns 200:

```
Access-Control-Allow-Origin: https://pivot.claude.ai
```